**Q: New to MCP here. I've cached four pages of a tool list and only the third one has gone stale. Do I have to download all four again?**

No. In the Model Context Protocol (MCP) 2026-07-28 specification, when a cached page expires, the client SHOULD re-fetch that page using its cursor, the request parameter that identifies the page. A page expires once its `ttlMs` (time-to-live in milliseconds) has elapsed since it was received. So you send `tools/list` again with the cursor for page three and leave the fresh pages alone.

There are two exceptions. If you need a consistent snapshot of the full list, you SHOULD re-fetch from the beginning without a cursor. If the cursor has become invalid, you SHOULD discard all cached pages and start over.